A researcher studying AI-assisted security notices that a single investigation follows only one line of inquiry. She asks whether anyone is trying several approaches to the same case at once.

Anthropic's Detection Platform Engineering team was experimenting with exactly that in CLUE (Claude Looks Up Evidence), its Claude-powered detection and response platform. The experiment was to run multiple investigation strategies in parallel and compare the results. It follows from how the team regards variation between runs: in CLUE the same alert might be investigated differently on different days, and sometimes a second path finds something the first missed. Anthropic described the parallel-strategy work as an experiment in progress and did not report results from it.